**An empty or unexpected project number in the EFS storage dialog**

A project number that is blank, or that belongs to some project other than the one whose organization will use the bucket, signals the wrong organization on Claude Models on Google Cloud (Anthropic managed). So does being asked to choose a provider. The fix in either case is to open the Claude Console from the intended project. In the right organization, the number arrives already filled in and no provider choice appears in **Connect storage**, the dialog for connecting a customer-owned bucket in Enterprise Frontier Safeguards (beta).